**Q: What's the top-level layout of `portfolio.yaml` in claude-for-legal's `ip-legal` plugin?**

It has three blocks. The file is the IP register kept by the `/ip-legal:portfolio` skill in Anthropic's claude-for-legal repository. `metadata` describes the register itself, including `source_system`, which records where the data comes from: Anaqua, CPA Global, manual or none. `custom_rules` holds jurisdictions that the skill doesn't have built in, captured manually. `assets` is the list of tracked IP assets, each with an ID such as `TM-US-001`.

```yaml
metadata:
  company: "[Company Name]"
  generated: "[date]"
  last_updated: "[date]"
  last_audit: "[date or null]"
  source_system: "[Anaqua / CPA Global / manual / none]"

custom_rules:   # non-built-in jurisdictions captured manually
  []

assets:
  - id: "TM-US-001"
```